Suppose one member of a Claude Enterprise organization is blocked by the beta IP allowlist and their cloud scheduled tasks are still launching runs. There are two ways to end new runs for that person alone. The first is to remove them from the organization. The second keeps them as a member and strips every custom role that gives them the scheduled tasks permission.